**When sign-in opens in the system browser**

A marketing coordinator clicks to sign in from Claude Desktop on 3P, a Chrome tab opens, and the page won't load. The app itself is online, so she asks the IT desk why the proxy set for Claude doesn't help.

Pages that Claude Desktop on 3P opens in the system browser, as in some sign-in flows, follow the browser's own proxy settings, which normally track the OS. The managed keys that pin a proxy for the app, `egressProxyUrl` and `egressProxyPacUrl`, don't control the browser.

IT can pin the browser's route in either of two places: the browser's own policy, for example the Chrome or Edge `ProxySettings` policy, or the device's network profile. The technician deploys `ProxySettings` for Chrome. In-app sign-in is a different path and follows the app's proxy.